**Raise the limit or trim the history**

A streamed Claude response can run out of room in two ways while a tool argument is arriving unbuffered under `eager_input_streaming`. If the request's output limit was too low, the fix is a retry with a larger limit, and the signal is `stop_reason` `max_tokens`. If the context window was exceeded, the fix is a shorter conversation, and the signal is `model_context_window_exceeded`. In both situations the pending tool call may be truncated even though it parses, and no tool is executed.